Clock placement in Anthropic's elapsed-time technique for Claude API agents follows the type of the newest `user` message. For the first request, the marker (whole seconds, written like `[elapsed 252s]`) sits in a text block of its own, after the task. Once a message carries tool results, the marker joins the text of the last tool result, separated from it by a blank line:

```
<text of the last tool result>

[elapsed 252s]
```

Anthropic's measured runs with Claude Opus 5.5 used this format.